Going from a prompt to a typed Ruby value follows the order describe, send, read. Here the request goes to Claude Opus 5.6 and uses structured outputs, meaning the reply conforms to a JSON schema:

```ruby
class Mountain < Anthropic::BaseModel
  required :name, String
  required :height_meters, Float
end

message = client.messages.create(
  model: Anthropic::Model::CLAUDE_OPUS_5_6,
  max_tokens: 1024,
  messages: [{ role: "user", content: "name a tall mountain" }],
  output_config: { format: Mountain }
)

message.parsed_output
```

In the Claude Ruby SDK, describing means subclassing `Anthropic::BaseModel`, sending means passing the class as `output_config: { format: ... }` with the other request arguments, and reading means calling `message.parsed_output`.